After pointing Claude Desktop on 3P (the third-party deployment) at the company proxy, a network engineer at a university reads the firewall logs and finds laptops still connecting without it, for app updates and browser sign-ins. He suspects the setting did not apply.

The setting did apply. The HTTP proxy named in the managed-configuration key `egressProxyUrl` carries the app's and the agent's traffic, but these sources are not proxied:

- the workspace VM on Linux
- EDR sensors
- credential and header helper scripts
- update downloads
- the OS identity broker
- the system browser

Switching to a proxy auto-config (PAC) file, which chooses a proxy for each request, would not change the list. Anything that skips `egressProxyUrl` also skips the PAC file set in `egressProxyPacUrl`, so he has to plan for this traffic apart from both keys.